Access errors are the coded `403` responses of the Claude Tag API, a beta for Claude Enterprise organizations. Their code, in `error.details.error_code`, traces to one of three causes: the kind of key, the key's scopes, or a change your organization can't make. For example, `api_key_scope_missing` means the key lacks the scope the endpoint requires. When a `403` has no code, one possible cause is that the request came from a Claude sandbox with restricted network access; send it from outside the sandbox instead.